# Worked example: two ways to retire the same compliance settings block

An administrator uses the Anthropic Terraform provider, a public beta from the repository anthropics/terraform-provider-anthropic, and has applied the documented example for its `anthropic_compliance_settings` resource. That resource decides whether the organization's Compliance API is turned on, and the example switches it on:

```terraform
resource "anthropic_compliance_settings" "example_compliance_settings" {
  state = { enabled = {} }
}
```

Later the administrator wants this block out of the configuration. There are two ways to proceed, and they end differently.

**Path A: destroy the resource as it stands.** Terraform drops the resource from its state, the record of what it manages. Nothing changes in the API, because destroying `anthropic_compliance_settings` does not alter the setting there. The Compliance API was on before the destroy and is still on after it. This path suits an administrator who wants to stop managing the setting through Terraform while leaving it enabled.

**Path B: disable, then remove.** The administrator changes the required `state` argument to `state = { disabled = {} }`, applies it, and only then removes the resource. This is the sequence that the provider's documentation gives for turning the Compliance API off. It has a cost that Path A avoids: activity recording stops, and missed events can't be recovered.

| | Path A | Path B |
|---|---|---|
| Last value applied | `state = { enabled = {} }` | `state = { disabled = {} }` |
| Resource in Terraform state at the end | Removed | Removed |
| Compliance API at the end | On | Off |

The Terraform state looks the same after either path. What differs is the value of `state` that was applied before the resource was removed.